# Windows .NET and Linux Qt compared in the Zoom plugin's SDK wrappers guide

The Zoom plugin in `anthropics/knowledge-work-plugins` describes several ways to put a desktop interface on Zoom's native C++ SDK. Two of them, a C# app on Windows and a Qt app on Linux, differ in the following ways.

| Question | Windows .NET | Linux Qt |
|---|---|---|
| App language | Managed C# | C++, with Qt Widgets or QML |
| Route to the SDK | References `ZoomVideoSDK.Wrapper.dll` | Direct C++ calls |
| Native library | `videosdk.dll` and its dependencies | `libvideosdk.so` |

**Layers.** Windows has three links in its chain. The C# app references the wrapper DLL, a C++/CLI mixed-mode assembly, and that wrapper loads `videosdk.dll` and its dependencies dynamically at runtime. Qt has no wrapper layer: the application calls `libvideosdk.so` itself, and the library handles video/audio processing and network communication.

**Events and shared state.** A C# handler for the wrapper's `SessionStatusChanged` event must touch controls only on the UI thread, using `Dispatcher.Invoke(() => { ... })` in WPF or `this.Invoke((MethodInvoker)delegate { ... })` in WinForms. The Qt app handles events with signals and slots. Its display class, `QtVideoWidget`, guards the latest frame with a mutex:

```cpp
void QtVideoWidget::updateFrame(const QImage& frame) {
    QMutexLocker lock(&m_mutex);
    m_currentFrame = frame;
    update();  // Trigger repaint
}
```

**SDK files on the Linux side.** In the `videosdk-linux-qt-quickstart` layout, the `src/` folder holds SDK headers in `include/` and SDK libraries in `lib/`. The Qt6/Qt5 build is configured in `CMakeLists.txt`, session settings sit in `config.json`, and the `VideoSDKQtDemo` executable is built into `bin/`. A `run_qt_demo.sh` script at the project root runs the demo.